A support lead, Giorgio, collects failure reports from teammates whose Claude Code background sessions wouldn't start on update morning. The reports show several different error codes, so he begins filing a separate bug for each.

They may share one cause. On an npm installation, while `npm install -g @anthropic-ai/claude-code` is replacing the binary, Claude Code may be unable to run it to start the background service that hosts background sessions. The failure can read `EACCES`, but in the same reinstall window it can name another code, such as `ENOENT` or `ENOEXEC`, or `EUNKNOWN` or `EPERM` on Windows. Giorgio should ask teammates to retry once the install finishes.

One report deserves separate handling. An `EUNKNOWN` that persists across retries has a different cause, usually a Windows software restriction policy such as Group Policy or AppLocker, which is a question for the Windows administrator.